An invited person who finds no way to comment on a Claude artifact may be looking at a sheet, or at an artifact also set to "Anyone with the link," since invitees can't comment on either. Where commenting does work, they can't mention anyone, get no comment emails, and can ask Claude in a comment only when editing rights and a doc coincide. These limits cover people invited by email, a beta feature, with "Commenter" or "Editor" access.